On earlier Claude models a developer could fix a thinking budget manually with `budget_tokens`, the mode called extended thinking. In the other mode, the model itself decides how much to think while effort steers it. That mode is adaptive thinking. It is always on for Claude Opus 5.6, Claude Sonnet 5.6, Claude Fable 5.2 and the legacy Claude Fable 5, whereas the listing for Claude Haiku 5.5 says only "Adaptive" and omits the "always on" qualifier.